**My comparison spreadsheet pairs rows by setting: low with low, medium with medium, for Claude Sonnet 4.6 and Claude Sonnet 5. A reviewer called that apples to oranges. What should I pair on?**

Pair on how long the thinking actually turns out to be. When benchmarking these two models, the settings should be matched by observed thinking length and not by the name of the effort level (effort is the parameter that trades intelligence against token spend).

Your reviewer has a point, because the names don't line up across versions. Roughly, Claude Sonnet 5 at `medium` is comparable in intelligence to Claude Sonnet 4.6 at `high`, and Claude Sonnet 5 at `high` to Claude Sonnet 4.6 at `max`. Record the thinking length for each run, then compare the configurations whose lengths are similar.